For work on payment links, a developer integrating with Airwallex through Claude has `create_payment_link` and `list_payment_links`. For work on transfers there is one more tool: `create_transfer` and `list_transfers` are joined by `simulate_transfer_result`. Both groups thus have a "create" tool and a "list" tool, and both belong to the Airwallex Developer MCP (Model Context Protocol) server in the Claude marketplace.